Checking agent and environment definitions into version control is the recommended way to manage them in Claude Managed Agents. The files describe the agents and environments, and a CLI command syncs them. TypeScript code that creates these objects through the SDK's `client.beta` methods is intended for situations that require programmatic provisioning, so it is the fallback. The command that performs the sync from files is `ant apply`, part of the `ant` CLI.